Before moving its product-manual generator to a different cloud, a bicycle-parts maker wants to know where continuing an unfinished Claude turn will still work, and under which terms.

The feature is Resumable Messages. It is in beta on every platform that offers it, with the beta header `resumption-2026-10-08`:

- Claude API
- Amazon Bedrock, except AWS GovCloud
- Amazon Bedrock (`bedrock-runtime`), through InvokeModel only and not Converse, also except AWS GovCloud
- Claude Platform on AWS
- Claude Models on Google Cloud, both Anthropic managed and Google managed
- Microsoft Foundry

A move to `bedrock-runtime` therefore means calling InvokeModel. As a beta feature, Resumable Messages falls under the company's agreement with Anthropic, such as the Commercial Terms of Service, together with the Beta Services section of the Service Specific Terms.